A message arrives at a lash salon in the evening: a client says her eyes are sore and her lids are swelling after that day's appointment. Amara, who manages the salon, needs to handle it differently from an ordinary booking request. Beauty Salon CRM by MakeBox, a Claude plugin for hair, nail, lash and barber salons, has a separate component for such messages, named `client-had-a-reaction`. It handles a client who writes about burning, itching, swelling, a rash, blisters, sore eyes or trouble breathing after a service. The services it names are color, bleach, lash, nail and wax, along with other salon services. Sore eyes and swelling after lash work are both on that list, so Amara's case falls under this component when she raises it in the chat.